Omar's stream-handling patch for `anthropic-sdk-typescript` starts every piece of content empty and fills it in from the incremental updates that follow. In testing, some pieces never receive an update and end up blank.

His assumption is the problem, because not every content block in a Claude API stream has deltas. The repository's CLAUDE.md file describes two other patterns. Some blocks arrive complete in `content_block_start`: `redacted_thinking`, server-tool results and MCP tool results. Others, such as compaction, arrive as a placeholder plus one delta.

New block types also keep appearing, so the file tells contributors to default to passing a whole block through. Omar changes his code so that a block it has no special handling for is kept as it arrived in `content_block_start`, and the blocks that were blank now come through complete.